**Answering the rest of a turn after a computer action fails**

Suppose one turn holds several calls to the computer toolset (beta) and an early one fails. The remaining computer calls in that turn are skipped, and each still receives an answer. The tool runner of the Python and TypeScript Claude SDKs sends it for you, while a hand-written loop has to send it verbatim. The wording used for browser calls differs, so it can't be reused here. For computer calls the exact answer is `Not executed: an earlier computer action in this turn failed.`